A consultant named Tomás is setting up Claude Code usage tracking for a client whose name has two words. He wants the dashboards to show the full organization name, and he was about to type it with a plain space in the label.

Whitespace isn't allowed in `OTEL_RESOURCE_ATTRIBUTES`, the environment variable that adds custom attributes to Claude Code's OpenTelemetry data. Inside a value, any character outside the allowed range must be percent-encoded, and a space is written as `%20`:

```bash
export OTEL_RESOURCE_ATTRIBUTES="org.name=Example%20Organization"
```

The equals sign needs the same care. When a value contains `=`, Tomás writes it as `%3D`, so a value meant to read `a=b` is entered as `a%3Db`. The `=` between a key and its value stays as it is.